A boy practicing math on a phone types his answer in his own way, with words around the number, and worries that a rigid checker will mark him wrong. Rori, the student-facing math tutor from Rising Academies, uses Claude to handle such replies. Rori teaches through a mix of pre-written lesson plans and dynamically generated conversations, and within them Claude evaluates open-ended responses, recognizing correct answers despite varied formatting. Anthropic's case study calls this intelligent answer interpretation. It accommodates the different ways students express their thoughts and solutions, and the case study says this makes the learning experience more effective than traditional multiple choice formats.